A product switch in Claude for Government Config turns an entire product on or off. **Claude Desktop** is one example. Once an administrator turns the product off at any level that applies to a person, switching it on at a lower level has no effect. For instance, an off saved on the tenant Config page is not undone by an organization saving on, because the organization sits below the tenant in the chain of levels.